**Q: I saw something called TwinMind in the Claude marketplace. What is it?**

TwinMind is an AI meeting memory app, and its Claude marketplace listing carries the tagline "AI notes & Memory." The listing describes it as "your AI meeting memory." According to that description, TwinMind automatically captures your meetings and transcribes them, turning what was spoken into text. It then makes all of that material searchable and retrievable directly from Claude. The link between the two products is called the TwinMind connector, and it is what lets Claude look things up in the meetings that TwinMind has recorded.